**A coworker has a "Dialog expiry" row in Claude Code's `/config` and I don't. What am I missing?**

There are two things to check. The first is your version: the **Dialog expiry** row needs Claude Code v2.1.232 or later, even though the underlying `dialogExpiry` key has a lower requirement of v2.1.224. The second is where the key is already set. Claude Code hides the row while managed settings or the `--settings` flag supply `dialogExpiry`.

When the row is visible, changing it writes `dialogExpiry` to your user settings, `~/.claude/settings.json`. That key is the deadline for dialogs Claude Code forwards to a remote client, such as a Remote Control or SDK host, and for approving a held cross-session message.